When an MCP tool written in Python needs to log, report progress, read resources or interact with the user, the Python MCP Server Implementation Guide in the mcp-builder skill (`anthropics/skills`) points to parameter injection. The developer writes `from mcp.server.fastmcp import FastMCP, Context` and adds one extra parameter to the function signature. FastMCP, the guide says, can then supply that argument automatically. The parameter is written `ctx: Context`, as in this signature:

```python
@mcp.tool()
async def interactive_tool(resource_id: str, ctx: Context) -> str:
```